Two logs sit side by side on a release engineer's screen. One is written by his Claude Code hooks, the other by a deploy script that runs through the Bash tool. He wants to match the entries by session, but only the hook log carries an identifier.

Claude Code 2.1.132 closed that gap by adding the `CLAUDE_CODE_SESSION_ID` environment variable to the Bash tool's subprocess environment. Its value matches the `session_id` passed to hooks, so both logs can carry the same key. He adds one line to the deploy script:

```bash
echo "session: $CLAUDE_CODE_SESSION_ID"
```

With his hook recording `session_id` from its input and the script recording the variable, he can line up the two logs on that shared value. He needs 2.1.132 or later, the release that introduced it.